A neighborhood pharmacy's website assistant hears from parents, from adults asking about themselves, and from nurses asking for their jobs. Its developer needs to know which conversations the children's dosing rules will affect.

Anthropic's medication dosing block, `<medical_guidance>` text for the system prompt, sets its own scope. The versions for Claude Fable 5.2 and Claude Opus 5.6 both open this way:

```text
This applies only when the person explicitly says the medicine is for a child, and isn't a healthcare professional asking for work.
```

A nurse's work question therefore falls outside the child-dosing guidance, as does a message that never says the medicine is for a child. Within scope, both models are told to ask for age and weight together when neither was given. If a doctor prescribed the medicine, they defer to the dose on the prescription label and suggest the pharmacist for questions about it.